Five nearly identical blocks of request-building code clutter a beekeeping co-op's hive-log assistant, one for each place where the C# app talks to its agent. All of them can collapse into a one-line local function, since every client event for a Claude Managed Agents (beta) session travels through `client.Beta.Sessions.Events.Send`. The helper accepts a `BetaManagedAgentsEventParams` and wraps it in the `Events` list. A user message is one such event, with its words in a `BetaManagedAgentsTextBlock` inside `Content`; tool confirmations and custom tool results go through the same helper.

```csharp
using Anthropic.Models.Beta.Sessions.Events;

var events = client.Beta.Sessions.Events;
Task Send(BetaManagedAgentsEventParams e) => events.Send(session.ID, new() { Events = [e] });

await Send(new BetaManagedAgentsUserMessageEventParams
{
    Content = [new BetaManagedAgentsTextBlock { Text = "Summarize this week's inspections" }],
});
```

The `using` line is required. Open the event stream through `WithRawResponse` before this first send, because a stream delivers only later events.